**Comparison: a service account agent and Claude Cowork**

Jason Clinton, Anthropic's Deputy CISO, describes an agentic identity spectrum in his CISO's guide to agentic AI. Anthropic's incident response agent and Claude Cowork sit at opposite ends of it.

**Who is accountable.** The incident response agent is a bounded service account doing one job. Claude Cowork is at the human operator end: an employee at a keyboard answers for the outcome, and the agent acts for that person in systems they authorized, increasingly running in the cloud. Clinton calls Cowork's threat model straightforward because the agent is essentially Claude Code running locally or inside a hosted interface.

**How predictable the risk is.** The incident agent had one set of answers. It read no untrusted content, only Anthropic's logs and internal Slack, so injection would need an insider or compromised account. It read everywhere but wrote only new documents and Slack messages, with no edits, deletes, permission changes or external endpoints. The worst constructed outcome was mildly sensitive log lines in a locked-down channel, and SIEM (security monitoring) coverage of every action meant surprises would appear in minutes, not weeks. Anthropic accepted that profile without calling it risk-free. Cowork's answers differ for every use case, so controls set the bounds.

**How Cowork is bounded.** Clinton wants agent identity issued and revoked in the existing identity provider (IdP), with existing groups as the unit of policy. Cowork signs users in with SAML or OIDC and provisions with SCIM, and Enterprise plans add custom roles that scope capability by group. In Claude Enterprise Chat and Cowork, admins can limit the actions inside each connector, org-wide and per role, for example reads and searches but never deletes. Clinton says an agent will never attempt an action missing from its tool list. He warns that Claude in Chrome and Claude Code allow more degrees of freedom and are riskier if not governed well.